Nadia, a wedding photographer, left her phone in a taxi. Claude is asking for a texted code on her tablet, while her desktop browser at home is still signed in. She plans to ask Support to let her through.

That request can't succeed. With two-step verification by text message turned on, the "Confirm it's you" screen can't be passed without a code, and Claude's Support team can neither turn the feature off for her nor sign her in without one.

Two steps remain open to her. Since the number still belongs to Nadia, her mobile carrier can usually move it to a new SIM card, and codes will reach her again. In the meantime, she should not log out on the desktop: any browser or app where she is already signed in should keep working for now.